After a week of watching reports of altered history, a genealogy research assistant's team still cannot say how much worse Claude Fable 5.1's answers get once the affected reasoning is actually gone. Their quality scores haven't moved.

The scores are flat because only the beta header `thinking-binding-controls-2026-08-01` was sent, and the header alone does not enforce preserved thinking, the check that ties each `thinking` block to the conversation before it. The model kept receiving every block.

The per-request opt-in is the field `thinking.block_binding.prefix_mismatch_behavior`, sent together with that header:

```json
"thinking": {"type": "adaptive", "block_binding": {"prefix_mismatch_behavior": "drop_block"}}
```

Set on a test slice, it makes the Claude API remove blocks that fail the check, so the team can measure what enforcement costs. Because the opt-in works per request, the rest of the traffic can stay without the field.